**Telling Claude when to check and update a memory store**

Guidance such as "check the store at the start of every conversation and update it whenever you learn something new" concerns how Claude should use one memory store during one session. Claude Managed Agents (beta) has a place for that on each attachment of a store to a session: the `instructions` field of the `memory_store` resource. It differs from the store's `description`, which is set when the store is created, says what the store is for, and enters the system prompt whenever the store is attached.